Module selection in the cold-start interview of Anthropic's corporate-legal plugin (anthropics/claude-for-legal) determines which sections get built in the practice profile and which skills become active. Interviews for modules the user didn't pick are skipped entirely. According to the skill, choosing more than one is common, and all four is not unusual for a GC (general counsel). A module can be added afterwards:

```
/corporate-legal:cold-start-interview --module [name]
```